**Q: Which workshops were on the Tokyo Extended schedule, and how long was each?**

The schedule for Code with Claude: Extended Tokyo on 11 June 2026 listed 45-minute workshops led by Anthropic speakers. They included:

- "How we Claude Code" with Jason Schwartz, 10:00 to 10:45
- "Ship your first Managed Agent" with Koki Yoshida, 11:00 to 11:45
- "Agents that remember" with Sam Jiang, 12:00 to 12:45
- "Agent Battle: Mine the most diamonds in 45 minutes" with Liam Plambeck, 15:00 to 15:45

Anthropic said the workshops were adapted from the hands-on sessions it uses to train its own technical staff.